For every agent run, a crowdfunding site's job table should record which definition was used, which revision of it, which run resulted and what state that run reported. The developer was about to invent her own identifiers. With Managed Agents on Claude Platform, the Go SDK's create calls already return all four values.

`client.Beta.Agents.New` returns an agent, the reusable and versioned definition, which exposes `agent.ID` and `agent.Version`. `client.Beta.Sessions.New` returns a session, a run that references an agent, which exposes `session.ID` and `session.Status`.

```go
fmt.Printf("Agent: %s, version: %d\n", agent.ID, agent.Version)
fmt.Printf("Session ID: %s, status: %s\n", session.ID, session.Status)
```

The agent ID deserves permanent storage, since agents are persistent and later sessions reuse it. The session ID is what calls such as `client.Beta.Sessions.Events.Send` take when sending that run a message.